The Claude 4 Invite Sweepstakes, which Anthropic ran in 2025, set three requirements for participants: a registered Claude.ai account, residence in one of the eligible locations named in the Official Rules, and an age of at least 18 years. Employees of Anthropic, PBC and of its affiliates could not participate, and the exclusion extended to their immediate family members.